After every push to his meeting-notes plugin, Oleg opens the portal and clicks a button so the update gets looked at. He'd like GitHub to trigger that for him.

Anthropic's directory checks a plugin's tracked branch, the branch it watches for new versions, on a schedule. With the GitHub push webhook set up, the directory also checks when he pushes, without waiting for the schedule. Because Oleg has already submitted, he opens the plugin in the developer portal at claude.ai/directory/manage, goes to the **Settings** tab, and selects **Set up** under **Updates**.

His manual route still works when he wants a check right away: open the plugin from **Submissions** and select **Check for new commits** on its page. A new version that passes is then published according to the plugin's publish setting.